# Code review: a custom Claude skill with naming and path problems

A teammate submitted a custom skill, a folder of instructions that Claude loads for matching tasks. The folder is called `acme-brand/` and contains `SKILL.md`, `references/voice-and-tone.md` and the Python script `scripts/check_contrast.py`. The submitted `SKILL.md` reads:

```markdown
---
name: brand-guidelines
description: Apply Acme Corp brand guidelines to presentations and documents, including official colors, fonts, and logo usage.
---
1. Match our voice and tone.
2. Run `python3 /home/sam/acme-brand/scripts/check_contrast.py` on any color pairs you chose.
```

**Folder name (must fix).** The directory name has to match the `name` field. Rename `acme-brand/` to `brand-guidelines/`.

**Step 1.** The voice rules sit in `references/`, which is the right place for longer background that Claude reads only when a step calls for it. The step never mentions the file, though. Give its path where Claude needs it.

**Step 2.** The path points to one person's machine. Reference the script with `${CLAUDE_SKILL_DIR}` so that the path resolves wherever the skill is installed.

**Approved as is.** Checking whether a text and background color pair has enough contrast is more reliable as a program than as instructions, so the code belongs in `scripts/`, where Claude runs it while following the skill. The missing `assets/` folder is also fine: `SKILL.md` is the only required file, and `references/`, `assets/` and `scripts/` are all optional.

Revised body:

```markdown
1. For wording, follow `references/voice-and-tone.md`.
2. Before you finish, run `python3 ${CLAUDE_SKILL_DIR}/scripts/check_contrast.py` on any color pairs you chose.
```